Two organization-wide security changes in the Admin API are meant for a short-lived `org:admin` access token because they are sensitive actions, requests that affect how a Claude Console organization is protected or monitored. Swapping in a new IP allowlist uses the first request below. Switching the Compliance API on or off uses the second.

```
POST /v1/organizations/ip_allowlist
POST /v1/organizations/compliance_settings
```